To cut noise, a ticketing platform's developer wants a list of cases where logged sign-offs agree with current security results.

These are the Match rows of the Compliance API's daily Security posture check, and they need no action. Treat a `null` `state` as `in_force`, and compare the newest stored attestation activity with the endpoint's entry:

- `attested`, `changed`, or `renewed`: `attested_at` equals its `created_at`, `state` is `in_force`, and `status` pairs with the activity's value, as `attested_completed` does with `completed`.
- `cleared`, or no activity: `attestation` is `null`, unless `status` is `failed` with a `null` `current_value` and no newest activity has the value `control_failed`.
- `lapsed` with `completed` or `control_failed`: `attestation` is `null`.
- `lapsed` with `accepted_risk`: `attestation` is `null`, or has the earlier activity's time with `state` `check_passing` or `setting_changed`.